A museum's collections assistant has the code execution tool switched on and a working `search_artifacts` tool, yet each search still arrives as a separate direct call. The developer expected Claude's scripts to be able to use it.

Programmatic tool calling, meaning tool calls made from Claude's code inside the code execution container, is enabled tool by tool. The `allowed_callers` field is what makes a tool callable from that code, and omitting it defaults to `["direct"]`.

```json
{
  "name": "search_artifacts",
  "description": "Search the collection. Returns matches as JSON objects.",
  "input_schema": {
    "type": "object",
    "properties": { "query": { "type": "string" } },
    "required": ["query"]
  },
  "allowed_callers": ["code_execution_20260120"]
}
```

The request also needs code execution version `code_execution_20260120` or later and a supporting model such as `claude-opus-5-6`. The field guides Claude but is not a security boundary, so the client should still handle a direct `tool_use`.